**Q: One of our employees changed her name, so I'm about to update her email address in our identity provider. With SCIM, Claude Enterprise will simply edit the address on her existing member record, won't it?**

No, the existing record isn't edited in place. With SCIM provisioning in a Claude Enterprise organization, updating a member's email creates a new member record. The member with the old email is removed, and a new member with the new email is created.

Keep this in mind before you trigger a manual resync, because an email change means a removal and an addition. Afterwards, you can check the result by going to Organization settings > Members and clicking "Export CSV".